One way to describe a Claude model's speed is to time the work of processing a prompt and generating the response while leaving input and output tokens per second out of consideration. The resulting figure serves as a broad gauge of the model's speed. Among the latency terms used for Claude, this measurement is called baseline latency.